More than 65 locations, around 1,250 staff and over $50 million in annual revenue describe the scale of one nonprofit social enterprise profiled in a Claude case study. Government contracts supply the predominant share of that revenue. The programs offered at those South Australian locations cover allied health, children's services, gymnastics, aquatics and recreation. The organization is YMCA South Australia, which uses Claude for Nonprofits.